**New to this repo. It gives the Anthropic client a custom `http_client` with event hooks, and one module calls `client.get` with `cast_to=httpx.Response`. What do I update for Python SDK 1.x?**

Both spots now deal in `httpx2` types. `httpx2` is the API-compatible fork of `httpx` that `anthropic` 1.x uses for HTTP.

Event hooks on your `http_client` receive an `httpx2` `request` or `response` argument. Since the attributes match those in `httpx`, hook logic stays put, and only annotations or `isinstance` checks change:

```python
import httpx2

def on_response(response: httpx2.Response):
    ...
```

For the low-level `client.get`, `client.post` and similar methods, the class in the `cast_to=httpx.Response` form is now `httpx2.Response`, again with the same attributes. The client passed as `http_client=` must itself come from `httpx2`; an old `httpx` client raises `TypeError` at construction.